A translation bureau's portal uses Claude Opus 5.6 to localize product manuals, and clients keep asking when a batch will be ready. The developer has been multiplying page counts by a number he made up.

He can ask the model. Claude Opus 5.6 can estimate how long its own work will take, and this needs no prompt changes. The question can cover a single task, such as one manual, or a whole roadmap, such as a client's full catalog.

Two cautions apply. The estimates are rough, so the portal shouldn't present them as exact. They also usually assume that the model does the work. When a job goes to the bureau's human translators, the prompt has to say that people will do it, for example: "Our two staff translators will do this work. How long will it take?"